# Design note: per-directory environment reloading in Claude Code

**Goal.** In a repository where each subproject has its own environment file, Claude's Bash commands should get the variables of the current directory and pick up edits to that file. The paths can't be listed up front, so the design pairs two Claude Code hook events: `CwdChanged`, which fires when a shell command in the main conversation changes directory, and `FileChanged`, which fires when a watched file changes on disk.

**Finding the directory.** The `CwdChanged` input carries `old_cwd` and `new_cwd` next to the common fields. A move into `src` arrives as `"old_cwd": "/Users/my-project"` and `"new_cwd": "/Users/my-project/src"`. The script looks for an environment file under `new_cwd`.

**Updating the watch list.** The hook returns `watchPaths`, an array of absolute paths. Each return replaces the dynamic list, so the previous directory's file drops out. When the new directory has nothing to watch, the hook returns an empty array, which clears the list. Files named in a `matcher` stay watched throughout.

**Starting the watcher.** Claude Code starts its watcher only once something names a file. Three seeds work: a `FileChanged` group whose matcher names at least one file, a `SessionStart` hook returning `watchPaths`, or a `CwdChanged` hook returning `watchPaths`. This design uses the third.

**Handling changes.** The reload group leaves out `matcher`, so it matches every watched file without adding to the list. A `"*"` matcher was rejected because Claude Code would register a literal file named `*`.

**Passing variables.** The `FileChanged` hook writes to `CLAUDE_ENV_FILE`, and later Bash commands see those variables. Claude Code clears them at the next `CwdChanged` event, so the `CwdChanged` hook, which has the same access, writes the new directory's values on entry.